A user of the Privacy Legal plugin on the Claude marketplace who wants to update escalation contacts, shift risk posture or revise the Data Processing Agreement (DPA) playbook does not need to repeat the entire cold-start interview, the interview through which the plugin first learns a privacy practice. A single change to the privacy practice profile can be made through a guided process instead. The component that handles this is named customize.